A customer's IP allowlists, zero data retention, and similar arrangements of its own don't carry over to requests that a linked Claude API product makes. Those requests run in the product's organization, so they fall under that organization's rate limits, its data retention, and its encryption keys. This is how Anthropic's linked billing works, the beta feature announced November 17, 2026 for billing a product's usage to the customer's Claude Platform organization.